**Planning Scenario: Choosing Listeners for a Zoom Video SDK for Web Application**

A developer is listing the events that a Zoom Video SDK for Web application should handle for chat, recording, captions, devices and network quality. The quick reference table in the Zoom plugin for Claude, which sorts event names by category, supplies most of the list.

For messages between participants, the developer turns to the Chat row and finds `chat-on-message`, `chat-privilege-change` and `chat-file-*-progress`. The asterisk is a wildcard, and the full reference describes `chat-file-upload-progress` and `chat-file-download-progress`. The Recording row adds `recording-change` and `individual-recording-change`, and the Transcription row contributes `caption-message`, `caption-status` and `caption-enable`.

Next come hardware and connection quality. The Device row offers `device-change` and `device-permission-change`. The Network row offers `network-quality-change` and the wildcard `*-statistic-data-change`, which matches `video-statistic-data-change` and `audio-statistic-data-change` in the full reference.

The application also receives messages on the command channel, for which the table has no row. The developer finds `command-channel-message` in the body of the reference, where it is described as firing when a command channel message is received.

```typescript
client.on('command-channel-message', (payload: {
  msgid: string;
  senderId: string;
  senderName: string;
  text: string;
  timestamp: number;
}) => {});
```

Four of the five fields, `msgid`, `senderId`, `senderName` and `text`, are strings, and `timestamp` is the only number. The developer notes that `msgid` is written entirely in lowercase here, whereas the `caption-message` payload spells its identifier `msgId`.